TravExp is a plugin listed in the Claude marketplace, at claude.com/marketplace/plugins/travexp. It lets a user create rich, interactive travel itineraries directly in Claude. According to its listing, TravExp tailors each itinerary to three things: the user's preferences, the destination and the time of year. The listing sums up the plugin in one line, "Create rich, interactive travel itineraries".